An overnight job run by Helen, a platform administrator at a publishing house, tried to remove a Skill through the Claude API and failed. The log shows only "400", because the script discards the response body, and Helen cannot tell what went wrong.

The status alone is not enough, since two error codes of the Delete Skill endpoint (`DELETE /v1/skills/{skill_id}`) share HTTP status 400: `claude_code_key_creator_not_member` and `organization_on_hold`. The Claude API puts the code in the response body, as the value of `error.details.error_code`. Helen should change the script to keep the body and log that nested value, which lets her tell the two cases apart. The error handling should also cover other failures, because this method, like any other in the Claude API, can return the general HTTP errors as well.